A paralegal tells the help desk that her new chats no longer open on the model the firm chose. She tried a different one on Tuesday, and it has stuck ever since.

That's how Claude Desktop on third-party (3P) behaves when `alwaysStartWithDefaultModel` is unset. The default model and its starting effort level (how much thinking Claude puts into a response) apply until the user picks a different model or effort level. The app remembers that choice and starts the user's new conversations and sessions from it.

Projects are an exception. In Claude Desktop 20.12914.0 or later, a model picked on a project's page applies only to the chats and tasks that the user starts there.

She can pick the firm's model again herself. If the firm wants every new conversation to reset, the administrator sets `alwaysStartWithDefaultModel` to `true`.